**Claude Platform on AWS + EFS: which storage, which key service?**

*Short version please.*

Amazon S3 for storage, AWS KMS for keys. Enterprise Frontier Safeguards (EFS), a beta offering of Zero Data Retention for eligible organizations, writes Sealed Safety Data (prompts, responses and model reasoning, encrypted in Anthropic's format) to storage you own. On Claude Platform on AWS, that customer-owned storage is an S3 bucket. Customer-managed encryption keys are also available on that platform, through AWS KMS. One caution before using them: attaching a customer-managed key is permanent and turns off some features, so check the list of affected features first.